# Code review: returning custom tool results to Claude Managed Agents

A pull request added this TypeScript to a client for a Managed Agents (beta) session, where `callTool` is the team's own tool runner:

```typescript
const text = await callTool(call.name, call.input, signal);
await client.beta.sessions.events.send(session.id, {
  events: [{
    type: "user.custom_tool_result",
    custom_tool_use_id: call.id,
    content: [{ type: "text", text }],
    is_error: false
  }]
});
```

The event shape is right. The comments below compare the rest with Anthropic's reference custom tool loop (`@anthropic-ai/sdk` 1.19.0 or later).

**Exceptions skip the send.** If `callTool` throws, no result goes out. Catch the error, set the text to `Tool failed: ${error}` and send `is_error: true`. Empty output should become `text || "(no output)"`.

**Use a client with more retries.** The reference defines `const sessions = client.withOptions({ maxRetries: 10 }).beta.sessions` and routes `events.send`, `events.stream`, `events.list` and `retrieve` through it.

**Pass the signal to the request.** The call should read `sessions.events.send(session.id, { events: [event] }, { signal })`.

**Move sending into a helper that classifies failures.** For an `Anthropic.APIError`, compute `error.status ?? 500`. Throw on 401 and 403. Wait 10 seconds and try again on 5xx, 408, 409 and 429. Log and drop the event for any remaining status under 500, because repeating the request would get the same answer, as it does for an archived session.

**Add the SDK types.** The helper's parameter is `Anthropic.Beta.Sessions.BetaManagedAgentsEventParams`, while a stream handler takes `BetaManagedAgentsStreamSessionEvents`. Type `call` as `BetaManagedAgentsAgentCustomToolUseEvent`, or as a union with `BetaManagedAgentsAgentToolUseEvent` and `BetaManagedAgentsAgentMCPToolUseEvent` if it also represents the other tool calls.